**Forum thread: "Can Claude point to *my* help articles, and on which model?"**

> I run a bike-repair help site. I want Claude to answer from my articles and say which one it used. What feature is that, and will it work where I deploy?

**Accepted answer**

What you describe is RAG (Retrieval-Augmented Generation) with attribution, and Claude Platform covers it with search result content blocks, of type `search_result`. Claude gives them the same citation treatment that web search results get.

Placement depends on your product. With the Messages API you can put the blocks straight into a user message or return them in a tool result. Managed Agents takes them in tool results only.

On deployment, the feature has stable status on all of these:

- Claude API
- Amazon Bedrock, plus Amazon Bedrock (bedrock-runtime)
- Claude Platform on AWS
- Claude Models on Google Cloud, Anthropic managed or Google managed
- Microsoft Foundry

It is also eligible for ZDR, although Covered Models come with restrictions.

Check that your model ID is on this list:

- **Opus:** claude-opus-5-6, claude-opus-5-5, claude-opus-5, claude-opus-4-8, claude-opus-4-7, claude-opus-4-6, claude-opus-4-5-20251101
- **Sonnet:** claude-sonnet-5-6, claude-sonnet-5-5, claude-sonnet-5, claude-sonnet-4-6
- **Haiku:** claude-haiku-5-5, claude-haiku-4-5-20251001
- **Fable:** claude-fable-5-2, claude-fable-5-1, claude-fable-5
- **Mythos:** claude-mythos-5-2, claude-mythos-5-1, claude-mythos-5, claude-mythos-preview

Pick any of them, wrap each article as a `search_result` block, and enable citations on it.